Three tools in MuleSoft's Claude marketplace listing carry "monitoring" in their names, and those names point to an overview, an instance and a drill-down. The exact identifiers are `fetch_monitoring_overview` for the overview, `fetch_monitoring_instance` for the instance, and `fetch_monitoring_drill_down` for the drill-down. Together they make up the listed monitoring tools of the MuleSoft MCP server, a Model Context Protocol server that can be added to Claude as a plugin.